**Values in the `plugins` map of `allowedPluginMarketplaces`**

The `plugins` map, used when an `allowedPluginMarketplaces` entry in Claude Desktop on 3P (third-party deployments) has `installationPreference` set to `by_plugin`, accepts four values per plugin: `available`, `auto_install`, `required` and `not_available`. The last one hides a plugin and also stops it for users who already have it. A plugin covered by neither its name nor the `*` wildcard is available, unless the organization's own server marks it.

```json
{
  "installationPreference": "by_plugin",
  "plugins": {
    "Linter": "required",
    "Notes": "auto_install",
    "Legacy": "not_available"
  }
}
```